Quoting one figure for accelerated Claude Opus 5.6 output on Google Cloud is only safe once the offering is known. If Google Cloud operates it, as with Claude Models on Google Cloud (Google managed), Google Cloud's own price list gives the rate. Anthropic's fast mode rates of $8 input and $40 output per million tokens are valid for the other offering, Claude Models on Google Cloud (Anthropic managed).